The GetYourGuide plugin, which appears in the Claude marketplace on claude.com under the tagline "Book Tours & Activities", names a single tool in the Tools part of its listing:

```
search_activities
```

No other tool is shown on the listing, so `search_activities` is the complete list of tools that the marketplace page gives for GetYourGuide.